**`tunnel-gateway`: proxy image and setup component**

`tunnel-gateway` is the proxy image of the MCP tunnel stack in Claude Enterprise. It has a second job as well: the same image runs the setup component. In release 3.0.0 its version is `v1.0.0`, and it is one of two images in the release, the other being the tunnel client image `tunnel-client`.